**Q: If one of the named agents in anthropics/financial-services needs another, it just invokes it directly, right?**

No. In these Claude Managed Agent templates, named agents never call each other directly. An agent that needs another emits a `handoff_request` in its output. Something outside the agents then routes that request as a new steering event, a message directing the work, to the target session. The router can be the repository's `scripts/orchestrate.py` or the firm's own Temporal, Airflow or Guidewire event bus. The reference script `orchestrate.py` hard-allowlists the targets and schema-validates the payloads, and its header comment sets out the threat model.